To keep the cloud bill tidy, a plant nursery's developer would like the Claude workspace behind its garden-advice chat to reuse `nursery-archive`, an Amazon S3 bucket that the company has owned for years. He opens the Claude Console ready to type that name.

The form expects a bucket that doesn't exist yet. Customer-owned storage, part of Enterprise Frontier Safeguards (EFS, in beta), is set up in the **Connect storage** dialog, reached from the **Data retention** page by selecting **Organization** and looking under **Storage destinations**. There you select **Amazon S3**, click **Continue**, and describe the bucket you will create:

- the AWS account ID where it will live
- the AWS region
- a **New bucket name**

Don't enter the name of a bucket that you already own. The nursery needs a fresh name, so `nursery-archive` stays out of this dialog.